**Decision guide: does the Melso plugin match your need?**

The Claude marketplace includes a plugin called Melso. These four checks compare a need against what its marketplace listing states.

**Check 1: the kind of work.** The plugin is described as a way to work with expenses, income, taxes and Gestiones, the last being the listing's own capitalized term. A task involving what a business spends, what it earns or its taxes falls among the named areas. A task outside those four is not mentioned in the description.

**Check 2: whose finances.** The wording is "your company's expenses, income, taxes and Gestiones". The stated subject is a company, so someone handling these matters for a business is the reader being addressed.

**Check 3: where the work happens.** The description ends with "in Melso". It fits a company that deals with these matters in Melso, and it names no other system.

**Check 4: who built it and what label it has.** Melso is credited as the maker, and the plugin is marked "Anthropic verified". Anyone recording the plugin's origin should note Melso as the maker and Anthropic verified as its marketplace status.

For example, an employee who wants to work with the company's expenses in Melso meets the first three checks. The listing to consult is at https://claude.com/marketplace/plugins/melso.